"Switch to Claude without starting over" is an Anthropic page at claude.com/import-memory that presents Claude's memory import feature. The feature brings a user's preferences and context from other AI providers into Claude. As Anthropic describes it, one copy-paste is enough for Claude to update its memory, and Claude then picks up right where the user left off.